**Four slips in PHP Managed Agents code, each with its correction**

These mistakes look plausible in code written for Claude Managed Agents with the Anthropic PHP SDK.

**Slip 1: handing the upload a path string.** `FileParam::fromResource` (class `Anthropic\Core\FileParam`) wraps an open file handle and a content type, and the upload is called on `$client->files`:

```php
$file = $client->files->upload(
    file: FileParam::fromResource(fopen($csvPath, 'r'), contentType: 'text/csv'),
);
```

**Slip 2: streaming with the default HTTP client.** A session's event stream is open-ended, and PHP's default buffered PSR-18 client never returns for it. Whether connecting for the first time or reconnecting, pass a streaming Guzzle client as the transporter:

```php
$streamingClient = new GuzzleHttp\Client(['stream' => true]);
$stream = $client->beta->sessions->events->streamStream(
    $session->id,
    requestOptions: ['transporter' => $streamingClient],
);
```

**Slip 3: linking a custom tool result to the wrong ID.** The reply to an `agent.custom_tool_use` event has three keys, and `customToolUseID` takes that event's own `id`. The content is an array of blocks:

```php
[
    'type' => 'user.custom_tool_result',
    'customToolUseID' => $event->id,
    'content' => [['type' => 'text', 'text' => 'All 42 tests passed.']],
]
```

A correct shape is not enough. The call's `evaluated_permission` comes first: an `ask` is confirmed before the tool runs, and a `deny` gets neither a run nor a result.

**Slip 4: handling an event twice after a reconnect.** History from the list call and the live stream can overlap. Record history with `$seenEventIds[$event->id] = true`, `continue` past any live event for which `isset($seenEventIds[$event->id])` holds, and store the ID of each new live event as it arrives.